**Custom tool error results and Claude's next step**

An error result from a Claude Agent SDK custom tool reaches Claude in one of two ways. Either the handler throws and the in-process MCP server forwards the raw exception message, or the handler catches the problem and returns its own text with `isError: true` (TypeScript) or `"is_error": True` (Python). Both paths leave Claude the same options: retry the call, try a different tool, or explain the failure. Developers should catch errors in the handler when the raw exception message isn't enough for Claude to act on.